**Explaining the ranking to a skeptical manager**

A records manager at a city planning office asks her developer why the permit assistant's keyword lookup places one document above another. She wants the logic in steps that she can repeat to her staff.

The lookup uses BM25 (Best Match 25), a popular lexical search algorithm for RAG (retrieval-augmented generation) systems. The Claude Academy course "Building with the Claude API" breaks its handling of a query into four steps:

1. **Tokenize the query.** Break the question into individual terms.
2. **Count term frequency.** See how often each term appears across all documents.
3. **Weight terms by importance.** Terms that appear less frequently get higher scores.
4. **Find best matches.** Return documents that contain more instances of the higher-weighted terms.

A permit number that appears once therefore counts for more than a common word that appears throughout the files.